**When one Claude Code message passes 1,048,576 characters**

A Python application built on the Claude Agent SDK accepts messages from Claude Code up to a length limit, and by default that limit is 1,048,576 characters per message. A longer message makes the SDK fail with text saying the JSON message "exceeded maximum buffer size of 1048576 bytes". Although the text speaks of bytes, characters are what the number measures. The setting behind the limit is the `max_buffer_size` option, and the exception that reports the overflow is `CLIJSONDecodeError`.